**`user.message` as the only input a run needs**

`user.message` is the event in which you describe work to a Claude Managed Agents session (beta), and for an agent with dynamic workflows enabled it's also all you send before a workflow run (the background execution of a multi-agent program) begins. No additional API call exists for it. The agent determines from the message whether and when to start a run, and you influence that by saying, in the message or in the system prompt, when a run is appropriate. Permission policies don't apply to starting the run, only to the tools its agents call. Dynamic workflows aren't available on Amazon Bedrock.